# Cross-clause consistency in the `/ip-clause-review` skill

The `/ip-clause-review` skill belongs to the ip-legal plugin in Anthropic's claude-for-legal GitHub repository. It reviews the intellectual property (IP) clauses of an agreement and produces a memo for attorney review. After examining clauses one at a time, the skill moves to Step 4, cross-clause consistency, which rests on the premise that "IP clauses fail as a system." Five checks make up the step.

**Grant against scope.** The license grant is compared with what is actually being licensed. The skill points out that permission to "use" a deliverable is narrower than permission to "use, modify, and create derivative works."

**Warranties against grant.** The warranties should reach everything the grant reaches. If a license covers patents, copyrights and trade secrets but the non-infringement warranty mentions only patents, the skill regards that as leaving gaps.

**Indemnity against warranty.** Whatever the warranty promises should be backed by the indemnity. In the skill's words, a warranty without indemnity is "a promise without a remedy."

**Termination against intent.** Termination may pull the license back, or a paid-up license may survive it. The skill calls either result defensible and asks only whether the outcome matches what the parties intended.

**Agreement against related documents.** The allocation of IP in the main agreement is compared with any related statement of work (SOW), order form or side letter, and Claude is instructed to flag conflicts among them.

The flags raised in this step go into their own part of the final memo, under the heading "Cross-clause consistency."